After asking Claude about refinishing kitchen cabinets, Dwayne, a retired bus driver on Claude Free, braces for a wave of paint advertisements and sales calls. He agreed to let his chats help improve Claude and suspects that means his interests are now being packaged for marketers.

That is not how the data is used. What Claude Free, Pro and Max users, including those running Claude Code with those accounts, share to help improve Claude is used solely to make Claude better for everyone. Anthropic does not use such personal data to contact people, to build profiles about them, to try to sell or market anything to them, or to sell the information itself to any third party. Separately, conversations flagged by safety classifiers may be used for Anthropic's trust and safety work. Dwayne can also change his choice at any time in his privacy settings.